In the smb-onboard skill of Anthropic's Small Business plugin, one field Claude extracts from the owner's website is price positioning, meaning whether the business sits at the premium, budget or mid-market level. The skill's website-research reference says this positioning is inferred, not guessed as a number. The result feeds the plugin's proposal and marketing skills.